How to Turn On Code Mode in a Claude Code Terminal Session

These steps apply to people who run Claude Code through Amazon Bedrock, Google Cloud's Agent Platform, Microsoft Foundry, or Claude Platform on AWS. Code Mode is an experimental Claude Code feature, and because it is off until you turn it on, you have to enable it yourself before a terminal session will use it.

1. Update Claude Code. Code Mode on these cloud platforms calls for version 2.1.331 or later.
2. Check the requirements for Code Mode before you launch.
3. Start Claude Code with Code Mode on. You do this by setting the environment variable `CLAUDE_CODE_EXPERIMENTAL_CODE_MODE` to `1` in the same command that starts Claude Code:

```
CLAUDE_CODE_EXPERIMENTAL_CODE_MODE=1 claude
```

The command has two parts. The first sets the variable, and the second, `claude`, launches Claude Code. The word "EXPERIMENTAL" in the variable's name matches the feature's status as an experimental option.

Updating to version 2.1.331 or later is only the first step. The update alone does not switch Code Mode on, since the feature stays off until you enable it, and the command above is the way to launch with it enabled.